**Does your application use both kinds of tool?**

When requests include server tools alongside client tools, the code that processes tool calls must cope with both showing up together in one response. A loop that seldom met that combination under Claude Opus 5.5 deserves a check, as no API error necessarily announces the change. The model that combines server and client tool calls more often is Claude Opus 5.6.